**Q: Tool use is in the appendix of Anthropic's Bedrock prompting course, not a numbered chapter. True?**

True. The Bedrock Edition of Anthropic's Prompt Engineering Interactive Tutorial, in the anthropics/courses GitHub repository, lists tool use in its appendix, which is titled "Beyond Standard Prompting". The appendix follows the 9 numbered chapters and covers four topics:

- Chaining prompts
- Tool use
- Empirical performance evaluations
- Search & retrieval

Anthropic's README describes the appendix as containing "even more advanced methods", and its table of contents places it after Chapter 9, Building Complex Prompts (Industry Use Cases).